SEP-1319, the Final Model Context Protocol (MCP) proposal created on 2025-08-08, refactors the specification document only. It intentionally leaves the on-the-wire format unchanged, so the JSON payloads are identical under the old and new structure. The proposal is fully backward-compatible, and existing compliant clients and servers require no changes. Its primary impact falls on developers who read the specification and on tools that parse it to generate code or documentation.